A freelance translator, Tomás, installed a Claude plugin for legal contracts. This month he is translating a novel and wants the contract instructions out of the way until the next legal job arrives.

He can switch the plugin off rather than delete it. In claude.ai or the Claude desktop app, he opens it from his plugins list (claude.ai/customize/plugins/yours) and turns off its toggle. When a plugin's page has no toggle, the off switch is in the plugin's menu. Later he opens it again and turns it back on.

One case works differently. If the page has no toggle and he added the plugin himself from a marketplace or from Anthropic's directory, the menu can't turn it off. Then he removes the plugin and adds it again when contract work returns.